`/resume` in Claude Code has a search box that, since version 2.1.122, accepts a pasted PR (pull request) URL. Given such a URL, it finds the session that created that PR. The lookup works for four hosts: GitHub, GitHub Enterprise, GitLab and Bitbucket.